**Q: Is there anything in Anthropic's claude-for-legal repo for checking a firing before it happens?**

Yes. The employment-legal plugin (Employment Counsel) in the GitHub repository anthropics/claude-for-legal includes a skill called termination-review, invoked as `/termination-review`. It covers three areas: detecting high-risk flags, handling severance and release, and working out final pay timing by jurisdiction. As its argument, you give it a description of the termination or attach documentation.

The skill is meant to be used when a user says "reviewing a termination", "can we fire this person" or "term review", or simply describes a termination scenario. According to the plugin's README, every output is a draft for attorney review and not a legal conclusion.